Repository bundles, the uploads of a local repository that Claude Code makes for `claude --cloud`, have two basic limits. The directory must be a git repository with at least one commit, and the bundled repository must be under 100 MB. A larger repository falls back to bundling only the current branch, then to a single squashed snapshot of the working tree. If that snapshot is still too large, the upload fails.